Output that fails to match a schema is rare, but code moving to a model later than Claude 5.5 has to allow for it. With strict tool calls or structured outputs, such a response can end with a stop reason that Anthropic added on December 21, 2026:

```
schema_enforcement_failed
```

Logic that checks why a Claude API response stopped needs a case for this value, and the SDK should be updated as well. Both tasks belong before the model switch.